**Q: What's the default page size on the Claude API's organization rate limits list? I assumed it cuts off somewhere unless I ask for more.**

There is no default cutoff. If you omit the `limit` query parameter on `GET /v1/organizations/rate_limits`, every remaining matching entry arrives in a single page, and the response's `next_page` cursor is `null`. The `limit` parameter is optional and sets the maximum number of items per page. It accepts values from `1` to `1000`. Setting it is what can truncate the result, so a script that wants the whole list in one request should simply leave `limit` out, while one that wants smaller pages can send something like `?limit=10`.